Reading a session's history should happen while a live connection is already collecting new events. For a Java client that rejoins a Claude Managed Agents session (beta), this puts the history loop inside the block that owns the stream, ahead of the live loop. The open stream buffers in the meantime, and `for (var event : stream)`, available from Java SDK 3.3.0, comes last. The call that has to run before everything else is `streamStreaming`.

```java
try (var stream = client.beta().sessions().events().streamStreaming(session.id())) {
    // open and buffering
    for (var past : client.beta().sessions().events().list(session.id()).autoPager()) {
        // history first
    }
    for (var event : stream) {
        // live events second
    }
}
```